Halfway through a long chat about tomato blight, a gardening advice app on Claude Opus 5.6 gives the model more room to answer and asks it to work harder. The developer worries that changing these settings mid-conversation will invalidate the reasoning already stored in the history.

Those changes are safe on the Claude API. Claude Opus 5.6 has preserved thinking, so thinking blocks sent back to it get a prefix check, which tests whether the content before each block is still what it was when Claude produced the block. Only three things are compared: `system`, `tools`, and messages. Request parameters sit outside the comparison, so `max_tokens`, `effort`, `model`, `tool_choice`, `metadata`, `thinking.display`, and other parameters can differ from turn to turn without counting as a change. Rewriting the system prompt to say "give longer answers" would count, so that instruction belongs in a new message at the end.